To prevent siloed thinking, Anthropic advises retailers to give their specialized AI teams representation from across business functions. It pairs this with a second recommendation, that accountability be clear. These two principles govern how centers of excellence, the teams charged with sustaining and expanding AI capabilities, should be structured according to Anthropic's Enterprise AI Transformation Guide for Retail.